**If Claude answers from the internet, how do I know it isn't making things up? I'd like to check its claims myself.**

You can check them through the citations. With web search enabled, asking Claude about a topic that benefits from current information leads it to invoke a search tool. That tool supplies content from the live web, which informs and grounds the response that Claude generates.

Every such response includes citations, so you can go to the sources and verify them yourself. For important information, cross-reference the cited sources to get the full picture, and rely on authoritative sources for critical decisions.